**We maintain an isolated environment just so our agent's generated code doesn't run on our app servers. Is that still on us with Claude Managed Agents?**

That chore belongs to the Messages API approach, where you provision your own sandbox for running agent-generated code. In Claude Managed Agents (beta), the session sandbox handles code execution, file operations and bash.

You give the agent the built-in toolset, and those tools run inside the sandbox automatically. In Python:

```python
agent = client.beta.agents.create(
    name="Task Runner",
    model="claude-opus-5-6",
    tools=[{"type": "agent_toolset_20260401"}],
)
```

Custom tools are the exception. Your own client runs them when `agent.custom_tool_use` events arrive, so they still need somewhere to execute on your side. If you deploy through Amazon Bedrock, check the Bedrock-specific guidance first, since parts of the standard migration don't apply there as written.